**A travel bot's budget cap versus a customer's upgrade request**

A travel booking app tells Claude Opus 5.6 to suggest only economy fares, and later the customer writes, "Show me first class." Which instruction prevails depends on who appears to have sent each one. Text in a `user` message counts as the end user speaking, and the model does act on it. Text attributed to the application operator outranks it in a disagreement. For the fare rule to hold, the app sends it through the Messages API with the `system` role.